**Q: After adding a "keep it short" note for the advisor, our logs show more advisor calls per task. Did I make things worse?**

Probably not. Anthropic saw the same pattern when testing the Claude API's beta advisor tool (`advisor_20260301`). A user-message line asking the advisor model for short guidance made the executor model consult it more often, but total cost still fell, because each consult was shorter.

```text
(Advisor: please keep your guidance under 80 words. I need a focused starting point, not a comprehensive plan.)
```

For the strongest cost-versus-quality tradeoff, combine this line with timing guidance that tells the executor when to call the advisor. Use the timing guidance in Anthropic's suggested system prompt for coding tasks, or the alternative Haiku block (aimed at Claude Haiku 4.5 executors on coding workloads) if you swapped that in.